**curl one-liner to fetch an RBAC group?**

For a Claude Enterprise organization, this retrieves a group from the Claude API by its ID:

```bash
curl https://api.anthropic.com/v1/organizations/rbac_groups/$RBAC_GROUP_ID -H 'anthropic-version: 2026-10-21' -H "Authorization: Bearer $ANTHROPIC_API_KEY"
```

Set two shell variables first: `RBAC_GROUP_ID` for the group's ID and `ANTHROPIC_API_KEY` for your API key. The command calls the Get RBAC Group endpoint, `GET /v1/organizations/rbac_groups/{rbac_group_id}`, sends the optional `anthropic-version` header, and authenticates with the key as a bearer token. A successful call answers with status 200 and an `RBACGroup` object in JSON. Organizations other than Claude Enterprise ones don't have the RBAC Groups API.